**Keeping proxy-held secrets from reaching Anthropic**

A secret stored on the side of Claude Code's self-hosted Agent Proxy can still travel to Anthropic under one configuration, and the same is true of a Google Cloud ID token created by the proxy. It happens when an entry in the proxy's secrets file permits an Anthropic host as a destination. To prevent it, leave Anthropic's hosts out of every entry's `allowed_hosts`.